Reversia monitors each merchant's Shopify store in real time. When content is created or updated, the platform detects the change and triggers a new Claude translation within 1 to 3 minutes, with no manual intervention. The pipeline behind this runs on Google's Cloud Run, and Cloud Tasks manages the priority of translation jobs.